A small research group at an agricultural firm discusses field trials in one Slack channel over many weeks. Their lead, Kwame, is tired of re-explaining the background every time someone asks an assistant for help, and he also wants some work lined up for a later point instead of right now.

Claude Tag addresses both concerns. It is Anthropic's way of bringing Claude into Slack as a teammate, announced in beta for Team and Enterprise customers on June 23, 2026. According to Anthropic, Claude remembers relevant context from the channels it is in, and it can plan tasks for later. For Kwame, that means giving Claude access to the trials channel, since the context it remembers comes from channels it belongs to, and then tagging @Claude when a task needs delegating.